`"attestation": null` on a control in Security posture results from Claude Platform's Compliance API means only that the response shows no attestation for it. Some attestations are left out of the response, so somebody may have attested anyway. For three `status` values the field is `null` without exception: `descriptive`, `not_applicable` and `not_evaluated`.

```json
"status": "descriptive",
"attestation": null
```